The `anthropic_beta_workspace` type in the Anthropic Terraform provider covers the same workspace as `anthropic_workspace` and adds one thing to it: `inference_data_privacy`, which attaches External Storage. Because both types refer to a single underlying workspace, a given workspace should be managed with one of the two types and not with both.